**I'm about to ship an integration with the Claude API and I've been burned before by vendors who drop fields without warning. If I keep sending the same version header, what is actually guaranteed to stay put?**

Two things are preserved for any given Claude API version, meaning the date you send in the `anthropic-version` header: the existing input parameters and the existing output parameters. A parameter that your requests send under that version stays, and so does an output parameter that your code reads.

Anthropic's broader commitment comes with a condition. Generally, it will not break your usage if you use the API as documented in the API reference. Build against documented parameters and behavior, since that is the usage the commitment covers.